The comps-analysis skill in the market-researcher plugin of Anthropic's financial-services repository closes its workflow with verification. When adding statistics, Claude is told to verify that ranges are correct (`B7:B9`, not `B7:B10`) and check quartile logic. Quality control means running sanity checks, verifying formula references, looking for `#DIV/0!` or `#REF!` errors and comparing against known benchmarks. Documentation includes date-stamping the analysis. The skill's practical tips add saving reusable templates, naming file versions with clear dates, and having someone else check the formulas.